A chess coaching app has two buttons beside its message box, "Deep analysis" and "Quick hint." The developer first wired them to swap in different system prompts, but that edits the cached prompt at the start of the conversation and affects more than the one message.

Claude's adaptive thinking, which determines per request whether to think and how long, can be steered for a single turn from the user message. Ending the message with a short instruction leaves the cached prompt as it is.

```python
if deep_analysis:
    text = question + " Please think hard before responding."
else:
    text = question + " Answer directly without deliberating."

messages.append({"role": "user", "content": text})
```

This Python snippet appends the steering sentence to the player's question before the Messages API call. A system prompt line applies to every turn, so the user message is the right place for a per-click choice.